**`claude remote-control` in untrusted folders**

`claude remote-control` is a Claude Code command whose handling of untrusted folders was improved in version 2.1.284. When it is run in a folder that the user hasn't trusted yet, it now asks for workspace trust on the terminal. Before that release, the command exited in the same situation.

```
claude remote-control
```